Before a board meeting, the treasurer of a sports club has to get through a long report, and she also wants to look at the draft that came before the current one. The club stores these files in Voltn, a European file sharing and collaboration platform. With the Voltn connector from the Claude marketplace, Claude can read and summarize Word, PDF and text documents kept in Voltn. The connector's reach covers earlier versions of those files too, so the treasurer is not limited to the latest copy. She can ask Claude for a summary of the current report, then ask it to read and summarize the previous version of the same file, all in natural language.